`step_up_credential_enrolled` is an activity type in the Claude Compliance API feed, listed through `GET /v1/compliance/activities`. It records that a user enrolled a passkey for confirming sensitive actions on their account. The response object is `StepUpCredentialEnrolled`, and its `credential_id` field is a string that identifies the enrolled credential. An identifier in that field looks like `"sucr_..."`.